**Q: I'm a bit lost with all the Claude Code and GitHub options. All I want is for every pull request to get reviewed, and I'd rather not write any workflow files. Is the GitHub Action the thing I need?**

Look at Code Review first. It reviews every pull request automatically, and you don't write a workflow for it. The Claude Code GitHub Action (`claude-code-action`) is a separate product that you configure through workflow files in your repository.

Two other related products are easy to confuse with the action. Claude Code in the cloud runs Claude Code sessions on cloud infrastructure instead of on your own machine. The GitHub Enterprise Server integration is for using Claude Code with self-hosted GitHub. Pick the GitHub Action when you want Claude Code running inside your repository's workflows.